# How to prepare a submission to an Anthropic Directory

The Anthropic Software Directory Policy sets obligations for developers who want an MCP server, Skill folder, plugin, app or other Software listed for Claude users. These steps gather what it asks for.

1. **Publish a privacy policy link if the rule applies.** When your Software collects user data or connects to a remote service, you need a clear, accessible link that explains data collection, usage and retention. Give Anthropic links to every applicable privacy policy, and present the policies to users as the law requires.
2. **Set up support.** Provide verified contact information and support channels for users with product or security concerns.
3. **Write documentation.** Cover how the Software works, its intended purpose, and how users can troubleshoot issues.
4. **Create a standard testing account.** Include sample data so that Anthropic can verify full functionality.
5. **Supply examples.** At least three working prompts or use cases must demonstrate the core functionality.
6. **Verify ownership.** You must own or control each API endpoint, domain or user interface the Software connects to, and any external resource it retrieves or renders. Plugins are the exception: a plugin may connect to any Connector approved in the Software Directory.
7. **Accept the terms.** Agree to the Software Directory Terms and follow the design guidelines Anthropic publishes that apply to Software.

Obligations continue after listing. You maintain the Software and address issues within reasonable timeframes. You also notify Anthropic of material changes to functionality, tool or capability descriptions, data practices or connected endpoints, and those changes may be re-reviewed.